A choice between quick setup and full setup is the first thing a user is asked when configuring Anthropic's `product-legal` plugin from the claude-for-legal repository. The message offering that choice is capped at 3-4 short lines, and Claude is directed to hold back the orientation and all interview questions until the user has picked a path. This opening message is called the "fork-first" preamble, and the instruction to show it comes from the plugin's cold-start-interview skill.